`pending_permission_requests` is an array in the Claude Code control protocol that the TypeScript Agent SDK uses. It sits on the control-response wrapper for a successful `initialize`, not inside the `SDKControlInitializeResponse` payload. The array lists the permission requests that this Claude Code process has issued and hasn't yet resolved. Claude Code v2.1.268 or later always includes it, while earlier versions could omit it. Every entry is a complete `control_request` message, in the same shape the session streams for permission requests while running:

```typescript
{ type: "control_request", request_id, request }
```